**Shippo and its connector for Claude**

Shippo is multi-carrier shipping software, meaning software that works with many shipping carriers instead of being tied to one. E-commerce businesses, marketplaces, and platforms use it to reach carriers around the world from one API. Those carriers include USPS, UPS, FedEx, DHL, and 40+ more.

The Shippo connector is listed in the Claude marketplace, and it brings this multi-carrier shipping into Claude. Its listing describes a range that runs from a single package to high volume. Whatever the scale, the connector acts against the user's own Shippo account, so the shipments, labels, and other work it handles belong to that account.

Access is set up through OAuth. A user signs in with Shippo one time.

For everyday shipping, the connector covers the path a package follows:

- It compares real-time rates across carriers.
- It creates shipments.
- It buys labels and can also refund them.
- It validates addresses and standardizes them.
- It tracks packages.

These abilities follow from what Shippo is. Because Shippo connects to USPS, UPS, FedEx, DHL, and more than 40 other carriers through a single API, a rate comparison made through the connector can set live prices from several carriers side by side. Once the rates are compared, the same connector is the place where the label is bought, the address is checked, and the package is tracked.